Whether the Claude API replied with a 4xx or 5xx status or could not be reached at all, the exception that the Anthropic Ruby SDK raises descends from `Anthropic::Errors::APIError`. Connection trouble has an extra diagnostic: the lower-level exception is available as `cause` on `Anthropic::Errors::APIConnectionError`, and on `APITimeoutError`, which subclasses it.

```ruby
begin
  anthropic.messages.create(
    max_tokens: 1024,
    messages: [{role: "user", content: "Say hello there!"}],
    model: Anthropic::Model::CLAUDE_OPUS_5_6
  )
rescue Anthropic::Errors::APIConnectionError => e
  warn "Connection problem: #{e.cause}"
rescue Anthropic::Errors::APIError => e
  warn "API error: #{e.class}"
end
```